On Monday, Sofia switched off every Claude Code hook across her education-software company to stop a misbehaving script. On Tuesday, developers reported that they could no longer create a remote machine from Claude Desktop, although nobody had touched that configuration.

The two are linked. The create option comes from an `sshHostCommands` entry, which has Desktop run the company's tool to make a machine and connect to it over SSH. Disabling hooks with the `disableAllHooks` settings key turns off `sshHostCommands` entries too. To give developers the option back, Sofia has to stop disabling hooks with that key.

If her aim is to allow only the entries she deploys and turn off users' own, the key for that is `strictPluginOnlyCustomization`, set to `["hooks"]`. It can also stop hooks from user, project, and local settings, depending on her other managed sources.